**How to point the `ant` CLI at Claude Models on Google Cloud (Anthropic managed)**

These steps make Anthropic's `ant` command-line tool talk to the Anthropic-operated Claude API that is reached through a Google Cloud project.

1. **Update `ant`.** Install the latest release, meaning 1.43.0 or later. A version older than 1.39.0 ignores the Google Cloud settings altogether and may send your requests to the Claude API.

2. **Find your workspace ID.** It begins with `wrkspc_` and is listed in the Claude Console under Settings > Workspaces. If you have no Console access, ask a colleague who does.

3. **Sign in with Google.** The command is `gcloud auth application-default login`. Skip `ant auth login`, which doesn't apply on this platform.

4. **Supply the project and workspace ID.** Either export `ANTHROPIC_GOOGLE_CLOUD_PROJECT` and `ANTHROPIC_GOOGLE_CLOUD_WORKSPACE_ID`, or pass the flags `--google-cloud-project` and `--google-cloud-workspace-id`.

5. **Remove the generic workspace setting.** Unset `ANTHROPIC_WORKSPACE_ID` and drop `--workspace-id` from your commands. Both send a header that this platform refuses.

6. **Check the result.** Run `ant auth status` and confirm that the active credential is `Google Cloud`. If it isn't, look for a higher-ranking credential, such as `ANTHROPIC_API_KEY`, still set in the shell.

With placeholder values, steps 3 to 6 look like this:

```bash
gcloud auth application-default login
export ANTHROPIC_GOOGLE_CLOUD_PROJECT=my-project
export ANTHROPIC_GOOGLE_CLOUD_WORKSPACE_ID=wrkspc_...
unset ANTHROPIC_WORKSPACE_ID
ant auth status
```